**What do I actually gain from the longer setup in legal-builder-hub?**

For about 15 minutes of your time, the full version of the `legal-builder-hub` cold-start interview (from Anthropic's claude-for-legal repository) adds four things to the role and practice-area questions of the 2-minute quick setup. You get a calibrated starter pack of community skills matched to your practice. You get a trusted-sources policy written to `allowlist.yaml`, the file that gates installs, with registries, publishers and licenses seeded from your deployment context. The interview also records your update notification preferences, and it captures your industry and team size as a signal for recommendations.